**Q: Are there separate configuration types for individual browser tools? What are they called?**

There are. The Claude Platform's beta Messages API defines a config override object for each of these tools in the browser toolset. `BetaBrowserReadNetworkConfig` holds the overrides for `read_network`, `BetaBrowserReadPageConfig` those for `read_page`, `BetaBrowserRightClickConfig` those for `right_click`, and `BetaBrowserScreenshotConfig` those for `screenshot`. The four names follow one pattern: `BetaBrowser`, then the tool name in capitalized words, then `Config`. These objects are separate types from the input objects, such as `BetaBrowserReadPageInput`, which appear in the `input` field of a tool use block and describe a single call.